Copying settings from an old wiki page, an intern at a bicycle-repair marketplace configures trace export for the shop's troubleshooting chatbot. The export fails, and she can't tell whether to fix her entries or wait for the vendor to recover.

In the Claude Console, hovering over **Failing** in the **Delivery** column shows the error for an OpenTelemetry destination (the OTLP endpoint and credentials that the Claude API sends spans to). Three errors likely point at what she typed:

* **HTTP error (status 401) or HTTP error (status 403):** the authentication header is wrong.
* **HTTP error (status 404):** the path in the **OTLP endpoint URL** or the **Traces endpoint URL** is wrong.
* **Redirect (status 3xx):** the endpoint redirected the request. The API doesn't follow redirects, so she enters the URL that it redirects to.

A `3xx` redirect also disables the destination.